When a Claude Managed Agents session stops at a tool call and waits, it needs an allow or deny decision from the client application. That answer takes the form of a user tool confirmation event sent to the session, which the Anthropic Java SDK's `beta()` namespace models as `BetaManagedAgentsUserToolConfirmationEventParams`. Two permission situations produce such a wait: the call's permission is `always_ask`, or it is `auto` and no determination was made.